**Q: Memory stores land under `/mnt/memory/`, which is outside my workdir. Do I need to allow those paths by hand when using `EnvironmentWorker`?**

No. `EnvironmentWorker`, the Python, TypeScript and Go SDK helper that handles polling, setup and tool runs for Managed Agents self-hosted sandboxes (beta), adds them itself. It puts the session's memory store directories in the `allowed_roots` option of `AgentToolContext` (TypeScript: `allowedRoots`; Go: `AllowedRoots`), the list of extra directories that the file tools can reach.

Stores attached with `access: "read_only"` get one more step. The worker adds their directories to `read_only_roots` (TypeScript: `readOnlyRoots`; Go: `ReadOnlyRoots`), so `write` and `edit` refuse paths under them. Each attached store has its own local directory, for example `/mnt/memory/user-preferences/`.